**Design note: state objects in client-side fallback**

Our assistant uses the client-side fallback middleware from the Claude SDKs, currently in beta, so that a refused request is retried on the fallback models that we list. This note sets the rules for the middleware's state object, which records the model that answered.

**Rule 1: one state follows the whole conversation.** Every request in a conversation gets the same state object. If we omit it, there is no record of which model replied, and the next turn goes back to the first model.

**Rule 2: clients never share a state.** We run more than one client, with fallback lists of different lengths. The SDK's message that the state's index is out of bounds means that the state was also used with a middleware whose list is longer. Each client therefore gets a separate state.

**How we verify both rules.** Two checks need no guesswork:

- On each response we read `model` and the `fallback` blocks, which reveal the models that ran. If every turn shows the first model being tried again after an earlier fallback, we check whether the state is being passed.
- We register a logging SDK middleware after the fallback middleware. Order matters here, because a middleware added after it observes every request, so each attempt appears in the log.

**Empty lists.** A client configured with an empty fallback list has the middleware turned off. Such a client performs no retries, so a missing retry there points to the list and not to state handling.